**Q: I'm poking around anthropic-sdk-python as a first-time contributor, and it looks as if the linter and type checker skip the copied httpx-aiohttp files on purpose. Have I got that right?**

You have. The vendored (copied-in) httpx-aiohttp code in `src/anthropic/_vendor/httpx_aiohttp/` is excluded from the Anthropic SDK for Python's own linting and type-checking. The exclusion is set through the `_vendor` entries in `pyproject.toml`. It exists so that the code stays easy to compare with upstream httpx-aiohttp. The copy is very close to the original: below a provenance header that Anthropic PBC added in 2026, `__init__.py` and `client.py` are byte-identical to the 0.2.0 source distribution, and `transport.py` differs only by two documented exception-mapping changes.